**Q: I thought Amazon Bedrock was only for getting text back from a model. We need something that actually carries out tasks in our company's internal systems. Wrong tool?**

Amazon Bedrock covers that need too. Developers can use it to build agents, and those agents execute tasks using your enterprise systems and data sources. Agent building is one of several things the service supports. Bedrock also lets you evaluate Anthropic's Claude models for your use case and privately customize them with your data, and it offers foundation models from Anthropic and other leading AI companies through a single API.